**Q: I'm auditing our MCP code for the feature where a server asks the client for an LLM completion. Which request and message types should I search for?**

You mean Sampling, which the Model Context Protocol (MCP) proposal SEP-2577 (created 2026-04-14) deprecates. For the request, result and message side, search for these six names:

- `CreateMessageRequestParams`: the parameters for `sampling/createMessage`
- `CreateMessageRequest`: the server-to-client request for sampling
- `CreateMessageResult`: the result of a sampling request
- `CreateMessageResultResponse`: the JSON-RPC response wrapper
- `SamplingMessage`: a message in a sampling conversation
- `SamplingMessageContentBlock`: the content block union for sampling messages

Extend the audit to the remaining deprecated Sampling types, which are `ToolChoice`, `ToolUseContent`, `ToolResultContent`, `ModelPreferences` and `ModelHint`. None of these types is removed during the deprecation period. Each one only gains an `@deprecated` annotation, and wire-level behavior stays unchanged.